Image Enhancer is a plugin listed in the Claude marketplace for repairing photos that are blurry, noisy or old. It works on a photo taken from the user's MegaScenes library and sharpens and restores it. According to the plugin's listing, the restored photo comes back with cleaner detail, less grain and restored faces, and at a higher resolution. The listing offers an "Add to Claude" button for adding the plugin.